**For self-hosted sandboxes in Claude Managed Agents, I expected a top-level `work` or `jobs` client in the TypeScript SDK. Does one exist?**

The work methods are nested under environments rather than placed at the top level. For a self-hosted environment, the Python and TypeScript SDKs expose three beta client methods:

```
client.beta.environments.work.poller
client.beta.environments.work.stats
client.beta.environments.work.stop
```

Alongside them is `client.beta.environments.work.worker(...)`, a factory that returns the self-hosted worker class, `EnvironmentWorker`. That class can also be imported directly, from `@anthropic-ai/sdk/helpers/beta/environments` in TypeScript or `anthropic.lib.environments` in Python. The regular environment methods, such as `environments.create` and `environments.archive`, are one level up on `client.beta.environments`.